**Web search in Claude Tag**

Web search in Claude Tag runs on Anthropic's servers rather than in the isolated sandbox where Claude does channel work. Because of that, none of the three settings that control the sandbox's network requests govern it. Those settings are domain entries (hostnames allowlisted in a bundle), connectors (credentials with allowed websites), and the network access setting of the channel's environment. They decide where API calls, `curl` fetches, and package installs can go.